**Q: My claude-for-manufacturing Quality Register page says "not yet" in the investigation columns for a new NCR. I assume that's because the root cause skill hasn't run, and nothing is broken. Correct?**

Correct. The quality register record contract has each field written by the skill that knows it at that moment. `ncr-writeup` knows the nonconformance report (NCR) fields and the status when it writes the NCR, so it fills those in. The investigation fields become known when `root-cause-capa` drafts the 8D, the eight-discipline investigation report, and that skill writes them then. A skill never writes a field it does not know yet. It leaves the field null, and the dashboard page shows that as *not yet*.